**Claude calls a tool on a turned-off MCP server in Claude Code**

No connection is made to an MCP server that is switched off, so a call to one of its tools never runs. What to do depends on intent. A server disabled on purpose can stay that way with no action, while one whose tools Claude needs is re-enabled through `/mcp` at the Claude Code prompt. You can recognize the case by the text Claude gets where the result would be: `MCP server "<name>" is disabled — re-enable it via /mcp to use its tools`.